The `bedrock` package of the Anthropic Go SDK supports Claude on Amazon Bedrock, and the endpoint determines which function you use.

```go
import "github.com/anthropics/anthropic-sdk-go/v2/bedrock"
```

`bedrock.NewMantleClient` is for the `bedrock-mantle` endpoint and streams over SSE. `bedrock.WithLoadDefaultConfig(ctx)` and `bedrock.WithConfig(cfg)` are for the `bedrock-runtime` endpoint, where either one serves the `InvokeModel` API.